# Design note: an append-only transcript for a Claude API agent with changing tools

**Context.** The agent gains and loses tools as a task moves through phases, and it receives a short reminder on each turn. The Claude API prompt cache matches on an exact prefix, and tools render first, so editing the top-level tool definitions invalidates the tools, system and messages caches together.

**Principle.** The top-level request stays fixed. Changes to tools, system prompt content or `effort` travel in system messages placed in `messages[]` after the cached prefix. These mechanisms are not enabled as a group, so the harness checks model support and beta header for each one individually.

**Tools.** The harness sends `tool_addition` and `tool_removal` blocks when the tool set changes. Either of two beta headers enables them: `mid-conversation-tool-changes-2026-07-01` or `inline-tools-2026-09-15`. Eligible models are:

- Claude Opus 4.8, Opus 5, Opus 5.5 and Opus 5.6
- Claude Fable 5, 5.1 and 5.2
- Claude Mythos 5, 5.1 and 5.2
- Claude Sonnet 5.5 and 5.6
- Claude Haiku 5.5

Claude Sonnet 5 lacks these blocks.

**Reminders.** Adding a reminder and deleting it one request later would invalidate the cache, so that pattern is rejected. The preferred path is a turn-scoped system message with `clear_at: "next_user_message"`, which remains in the transcript. It needs the header `mid-conversation-system-clear-at-2026-08-21` and works on the models that support mid-conversation system messages, which are the same thirteen listed above.

**Fallback.** When that beta is off, the reminder becomes a text block following the `tool_result` blocks in the user message. The harness never deletes older copies from the history.